`claude_chat_msg_...` is the ID form of a message in the documented Get chat messages example of the Claude Compliance API, which covers Claude Enterprise chats. The fields shown are:

| Object | Fields |
|---|---|
| Message | `id`, `role`, `created_at`, `content` |
| `files` entry | `id`, `filename`, `mime_type`, `size_bytes`, `md5`, `created_at` |
| `generated_files` entry | `id`, `filename`, `mime_type`, `size_bytes`, `md5` |
| `artifacts` entry | `id`, `version_id`, `title`, `artifact_type` |

`content` is an array of blocks like `{"type": "text", "text": "..."}`.